An architecture firm is trying out an agent that reorganizes drawing files, and the IT lead wants to approve every built-in action during the trial. The developer would rather not list each tool by hand.

Claude Managed Agents (beta) lets one permission policy cover the whole agent toolset. Set `default_config.permission_policy` on the `agent_toolset_20260401` entry when creating the agent. In the Python SDK:

```python
agent = client.beta.agents.create(
    name="Drawing Organizer",
    model="claude-opus-5-6",
    tools=[
        {
            "type": "agent_toolset_20260401",
            "default_config": {
                "permission_policy": {"type": "always_ask"},
            },
        },
    ],
)
```

With `always_ask`, each call to any tool in that toolset waits for approval. The other types are `auto`, where the server determines whether to allow, deny or ask, and `always_allow`, where calls run without a check. An MCP server's tools take their policy from their own `mcp_toolset` entry.